Two copies of a wedding-seating planner run in production, and nobody remembers whether either was tied to a particular geography. The team wants to know before switching how it reaches Claude.

The `region` value in the existing Python client answers that. On Claude Models on Google Cloud (Google managed), a client for the global endpoint looks like this:

```python
from anthropic import AnthropicVertex

project_id = "MY_PROJECT_ID"
region = "global"

client = AnthropicVertex(project_id=project_id, region=region)
```

One copy matches this pattern. The other uses a multi-region endpoint, which adds a task to its migration. Code on a multi-region or regional endpoint needs a check of which location Claude Models on Google Cloud (Anthropic managed) uses. That offering is the Claude API run by Anthropic and reached through a Google Cloud project. The team makes the location check alongside its review of model IDs and features.